`session.thread_status_idle` is emitted a second time after a `user.interrupt` hits a child thread waiting in `requires_action`, the state of being blocked on a pending tool call. In a Claude Managed Agents (beta) multiagent session, this new event carries `stop_reason: end_turn`, and the server sends it directly, without sampling the model. A thread that is part of a dynamic workflow run falls under separate dynamic-workflow interrupt rules.